**A shared bucket** limits what you can verify yourself with customer-owned storage in Enterprise Frontier Safeguards (EFS, beta). When your Amazon S3 bucket already receives Sealed Safety Data from one workspace and you select or attach it for another, new objects under `slab/` or `safeguards-data/slab/` don't show that the second workspace's change has taken effect. Because that change is not immediate, ask your Anthropic account team before you send real traffic through the newly added workspace.